**Choosing among several versions of a skill description**

After multiple rounds of revision, an Agent Skill author has several candidate versions of the `description`, and the newest is not automatically the one to keep. Later versions can overfit to the train queries that steered the edits, leaving an earlier version ahead on the queries that were set aside. Selection therefore rests on the share of those held-out validation queries each version passed, a figure called the validation pass rate.